An 8-12 page PDF carrying the firm's branding is one of three formats in which a client performance report is delivered. A Word document is provided so the report can be customized, and an Excel data appendix can be added as an option. These outputs are specified by client-report, a skill in the meeting-prep-agent plugin of Anthropic's anthropics/financial-services repository.